Reading is limited to what a given run needs, and writing is limited to what the user has approved. Those two limits describe how the skills in Anthropic's Claude for Manufacturing plugin are meant to handle a plant's data, and the plugin's README groups them under the heading "Your data stays yours."